**Attributing a local session to a deleted or departed user**

A Claude Enterprise integration may need to attribute a session after its user's account is gone. In the Compliance API's local session objects, which describe sessions run on users' machines, the email address cannot serve that purpose. Account deletion turns `user.email_address` into `null`, and so does the user's departure from the organizations that the key can read. The value that persists through account deletion, and is never empty, is `user.id`. A missing workspace has its own signal: a session that was not tied to one reports `null` in `workspace_id`.